A platform engineer named Tomás wants a later workflow step to log how many serious flaws each security scan turned up, without parsing a long report.

The Claude Security GitHub Action leaves a small file on the runner for this, at `$RUNNER_TEMP/claude-security-verdict`. It holds `key=value` lines. The key `verdict` is either `pass` or `fail`. The keys `findings`, `critical`, `high`, `medium` and `low` are counts of the findings in the verdict. A step placed after the action can print it:

```yaml
      - run: cat "$RUNNER_TEMP/claude-security-verdict"
```

One warning matters for whatever Tomás builds on these numbers: `findings=0` alone does not show a clean scan. His log should not label a run as clean just because that count is zero.